When a category is gaining momentum, a sample content brief promotes it alongside the shop's bestseller. For a vintage boutique's surging 90s band tees, the suggested message is "Nostalgia + authenticity. No reproductions, all vintage.", the angle is "Which era are you? 1990s vs 2000s collector's guide", and the timing is to capitalize now and feature them weekly. Top-selling leather jackets get the same three elements. Both entries sit under "Push hard (next 30 days)" in the retail boutique example of the content-strategy skill, part of Anthropic's Small Business plugin.